**Hunting for a switch that does not exist**

Every request for laptop session data fails in a veterinary chain's reporting tool. The developer has spent an afternoon comparing key scopes and admin settings, looking for the option that was missed.

The response is a 404 from the Claude Compliance API:

```text
Local sessions are not available.
```

It means that the endpoints for local sessions, which run on users' machines, are unavailable to the parent organization. The list endpoint, `GET /v1/compliance/apps/sessions/local`, returns it too, and the session ID plays no part. No customer-side key, scope or setting changes the response.

The condition can be temporary, so the tool should hold on to its queued session IDs and try again on its next scheduled run. If the message persists, the developer should contact their Anthropic representative and include the value of the `request-id` response header from a failed call.